To keep a hotel concierge chat going, its developer tried `fallbacks: "default"` on Claude Haiku 5.5, yet declined guest messages stayed declined. Sending a `fallbacks` list returned a 400 error. Both results are expected, because Claude Haiku 5.5 has no server-side fallback and no fallback credit.

The application can handle the refusal itself in three steps: detect the refusal in its own code, send the request to a second model, and continue the conversation on that model.

A retry that carries no credit token may go to any model, such as Claude Sonnet 5.5. Set `model` to that model's ID on your platform and review the fields that depend on the model. Forced tool use is one: Claude Haiku 5.5 accepts it and Claude Sonnet 5.5 rejects it. After a Claude Haiku 5.5 refusal, the retry also pays the full price of writing the second model's cache.